**I made a Claude Design prototype from Claude Code in my repo last week, then closed everything. How do I get back to that session to build it?**

Open the design from Artifacts, where Claude Design saves your designs, and look for the button beside Share. It reopens the Claude Code session that created the design. Once you're back in, ask Claude to build it.

Next time, if you're ready to implement right after designing, no handoff step is needed at all: remain in the same Claude Code session and tell Claude to build what it designed. This applies to designs that were made in Claude Code. For one started somewhere else, someone with edit access pastes its link into Claude Code inside the repository instead.